The supplier-quote-request skill in Claude for Manufacturing tells Claude how to record vague or missing statements when it ingests a supplier's bid. A lead time like "about a week" is not a lead time from a named event, so Claude keeps the words and leaves the split lead-time fields null. If the bid says nothing about the quality clauses, the record reads `not_stated`, never accepted. If no currency is stated, the currency is null and is never assumed.